**We run our MCP server as a hosted endpoint and also ship it on npm. I was told that means two separate MCP Registry listings. True?**

That isn't necessary. A single `server.json` for the MCP Registry (currently in preview) can hold both the `remotes` property, which describes remote endpoints, and the `packages` property, which describes packages such as an npm release. With the two together, one listing supports remote and non-remote installation:

```json
"remotes": [
  {"type": "streamable-http", "url": "https://email.example.com/mcp"}
],
"packages": [
  {
    "registryType": "npm",
    "identifier": "@example/email-integration-mcp",
    "version": "1.0.0",
    "transport": {"type": "stdio"}
  }
]
```

Combining them is optional: a server that has only `remotes` does not need a `packages` entry.